**Splitting a proposal among specialists**

At a software reseller, sales engineer Hannah has one agent that searches the web, reads internal files and calculates prices. With every tool in one place, she finds it hard to see which step went wrong.

The multiagent coordinator config in Claude Managed Agents lets her divide the job. The Claude Cookbook recipe "Multiagent: coordinate a specialist team" (May 2026) demonstrates it on a sales proposal. A coordinator runs three specialists, each with a scoped toolset: a web-search researcher, a file-reading librarian and a rules-based pricer. The coordinator also consults an advisor entry before writing; an advisor lets a working model consult a more capable model inside a turn. The recipe covers the `multiagent` field, per-role tool scoping, and the `thread_created` and `thread_message_received` event types. Hannah can map her three tasks onto those roles and give each only its own tools.